Hobby woodworker Petr sent his neighbor a Claude conversation about fixing a warped tabletop. He wonders whether strangers can browse some list of everyone's shared conversations or stumble on his by trying addresses. He is also thinking of dropping the link into a woodworking forum thread.

For a public link, available on Free, Pro, Max, and Ultra plans, Anthropic publishes no directory or sitemap of shared Claude chats. Each link is also a long random string that can't be guessed.

The forum is a different matter, because Anthropic can't control where a link gets posted. If Petr, or the neighbor he sent it to, puts the link on a public site such as a forum, social feed, or blog, anyone who finds it there can open the chat.